Suppose an application opens an OpenTelemetry span for each piece of work it does inside the read loop of a Claude stream, and wants that work shown together with the request. The way to get this grouping is a wrapper span, started by the application before the call and covering the entire read loop. The wrapper is needed because spans begun during reading are siblings, and not children, of the Anthropic SDK's `anthropic.messages.create` span.